**Zoom QSS API: base URL and OpenAPI spec location?**

The QSS reference in the partner-built Zoom plugin for Claude (`skills/rest-api/references/qss.md` in the GitHub repository anthropics/knowledge-work-plugins) gives both. Requests go to this base URL:

```
https://api.zoom.us/v2
```

The canonical OpenAPI JSON, which is the machine-readable description of the QSS endpoints on the Zoom API Hub, is here:

```
https://developers.zoom.us/api-hub/qss/methods/endpoints.json
```

The plugin's file mirrors that OpenAPI document, and the paths it lists, such as `/metrics/meetings/{meetingId}/participants/qos_summary`, are generated from it. For authentication details, the reference points to a separate file, `authentication.md`.